On Monday morning an accounts payable clerk at a marketing agency asks Claude about last month's freelancer payments and gets a permission error. A second question comes back with nothing at all, although she knows the agency pays dozens of people.

Both symptoms are covered by `troubleshooting-connection`, a component of the Wingspan plugin for Claude. It diagnoses Wingspan connection and permission problems. Its description says to use it when a Wingspan tool returns an authentication or permission error, and when the tools report nothing at all. The clerk can use it to diagnose the problem before she takes the empty answer at face value. If she ends up re-authorizing, the plugin's separate `connect` component is meant to be run afterward, and it reports who the connection is signed in as.